After it writes the practice profile, the `cold-start-interview` setup skill in claude-for-legal's employment-legal plugin asks, "Want to see what I can help with?" If the user agrees, Claude shows a specific, tailored list of what the plugin does best. It suggests starting with `/termination-review` on a hypothetical termination, described as the skill most likely to surface how the risk calibration reads. Claude skips the offer when the user already named a concrete first task during the interview.